**Q: A coworker told me I can start with Prophecy DataGPT for free and make the account during setup. True? And what if IT controls our connectors?**

Your coworker has it right. You can get started with Prophecy DataGPT, Prophecy's plugin in the Claude marketplace, for free by signing up for a Prophecy account when you connect. For companies that manage connectors, there is a second route: the admin can add DataGPT for everyone. If your IT department handles connectors, that admin is the person to ask about making the plugin available across the company.